Page 1 Requirements, the first formatting rule in the earnings-analysis skill's report template (earnings-reviewer agent plugin, Anthropic's financial-services repository), lists four things for the opening page of the earnings update report. They are a clear rating, such as MAINTAIN OUTPERFORM or RAISE TO BUY; an updated price target displayed prominently; a summary table with old and new estimates; and 3-4 paragraph-length bullets marked with the ■ character.